**Can one Claude Code plugin manifest list several command folders but only a single agents folder? I think mixing arrays and strings is fine, but I'd like confirmation.**

That mix is fine, and it is what the complete sample `plugin.json` in the plugin-structure skill's manifest reference does. The skill belongs to the plugin-dev plugin in anthropics/claude-plugins-official. Its sample sets the component paths, meaning the fields that point to a plugin's commands, agents, hooks and MCP servers, like this:

```json
{
  "commands": ["./commands", "./admin-commands"],
  "agents": "./specialized-agents",
  "hooks": "./config/hooks.json",
  "mcpServers": "./.mcp.json"
}
```

Here `commands` is an array of two directories, while `agents` is one string. The `hooks` and `mcpServers` fields each name a JSON file. Every value is a relative path beginning with `./`, which means relative to the plugin root.